A fleet tracking company has one AWS account for staging and another for production. An engineer runs the production Terraform configuration for Claude while his shell still holds staging credentials, and the run halts.

That halt is a built-in check of the Anthropic Terraform provider. With `platform = "aws"` (Claude Platform on AWS) or `platform = "bedrock"` (Claude Managed Agents on Amazon Bedrock), the provider stops unless the AWS credentials belong to the account in `aws_account_id`.

```hcl
provider "anthropic" {
  platform       = "aws"
  aws_region     = "us-west-2"
  aws_account_id = "123456789012"
  workspace_id   = "wrkspc_01AbCdEf23GhIj"
}
```

To fix it, he supplies credentials for account `123456789012`, through the default AWS credential provider chain or a profile named in `aws_profile`. On Claude Platform on AWS, matching the account isn't enough: the credentials also need the permissions in the IAM policies documented for that platform.